# Self-test: CMEK key configuration

Try each question about customer-managed encryption keys (CMEK) on Claude before reading its answer.

**1. The Claude Console shows Connection failed after you click Verify. Would the Admin API's validate call test something different?**
No. **Verify** in the Claude Console, **Add** on claude.ai and the Admin API's validate call run the same check.

**2. An AWS KMS policy has `org_` followed by a UUID in its `org_uuid` condition, and Anthropic's role gets access through IAM. How many faults is that?**
Two. The condition takes the Anthropic organization ID as a bare UUID, without `org_`, and the role's access belongs in the key policy itself. Also confirm that a `compartment_uuid` condition lists the compartment ID of each workspace the key is attached to.

**3. A Google Cloud KMS key has the organization label in uppercase. Is that acceptable?**
No. The Anthropic organization ID in the label must be lowercase. The key's primary version must also be enabled, neither disabled nor destroyed.

**4. An Azure Key Vault key is a 128-bit AES key. What now?**
AES keys shorter than 256 bits fail verification. Create a key of a supported type and add that one instead. Its current version needs the organization tag.

**5. On Claude Platform on AWS, a key policy contains both `aws:SourceArn` and `aws:SourceAccount`. Which one stays?**
`aws:SourceArn` stays and should not be removed. Delete `aws:SourceAccount` from both service principal statements, because Anthropic's calls to the key send only the source ARN. If the policy doesn't list workspaces, check that `aws:SourceArn` matches the workspace's ARN.